The final event emitted by a streaming proxy or wrapper is the place to expose metadata that a Claude eval needs. When such a layer is the app's entry point (the code that takes user input and returns the output) and it does not surface `model`, `usage` or `stop_reason`, a small additive change to that event makes them available. The eval runner can then record the fields per case, which lets the report derive cost and flag truncation.